**What reporting does an MCP Working Group owe, and when is it due?**

Working Groups report quarterly, at the end of January, April, July and October. That schedule comes from SEP-2149, the Final process proposal on Model Context Protocol group governance created on 2025-01-15.

Each update covers five things: progress against deliverables, blocked items and escalations, membership changes, upcoming priorities, and resource needs. It takes the form of a document posted in the Working Group's own category in GitHub Discussions. The written post is the required part. Talking it through with the Core Maintainers in a core maintainer meeting is optional, so a group can meet its obligation without presenting live.